**Plain-text rendering for screen reader users**

People who use a screen reader can have Claude Code, Anthropic's terminal coding tool, render its output as plain text, but they must opt in. Adding `"axScreenReader": true` to settings does it, as does setting `CLAUDE_AX_SCREEN_READER=1` or running `claude --ax-screen-reader`. Since version 2.1.210, pressing Shift+Tab to cycle permission modes also produces a spoken announcement of the change. The feature, introduced in Claude Code 2.1.208, is called screen reader mode.